`/reload-plugins`, the Claude Code command that applies pending plugin changes without a restart, sometimes runs on its own. Closing the `/plugin` panel after making changes in it causes Claude Code to run the reload automatically. Changes that happen outside the panel get no such treatment. After running a `claude plugin` command in another terminal, for example, you type `/reload-plugins` in the open session yourself.